**Q: Could someone explain how Claude's admin reporting is divided up? I can't tell if there's one reporting API or several.**

There are two separate families, and the question you want answered tells you which to call.

- **Usage and Cost Analytics API:** reports token usage and cost. It works for either kind of organization, Claude Console or Claude Enterprise.
- **Analytics APIs:** report either Claude Code use or how people use Claude in Claude Enterprise.

"How many tokens did we consume, and what did they cost?" goes to the Usage and Cost Analytics API. "How is Claude Code being used?" and "How do our people use Claude in Claude Enterprise?" go to the Analytics APIs. A report that mixes spend with those usage questions draws on both families.